A setting that gave the right amount of thinking on an earlier model may give a different amount on Claude Opus 5.6, even with an identical level name. The way to choose is to run the application's real tasks at multiple levels and weigh latency, cost, and quality, with `medium` as the first one tried. The setting under test is effort, which a Messages API request passes as `output_config.effort`.